A channel setup error reports partial success in the Claude Tag API (beta, Claude Enterprise organizations only). A setup request for a Slack channel first sets the channel up and then applies its settings, and this kind of error means that only the first step worked. The response gives the new channel's ID in `error.details.slack_channel_id`. One warning applies: after `slack_channel_set_up_settings_conflict` (status `409`), don't rely on that ID, because an overlapping change might have removed or replaced the channel.